**Which geography serves a Claude Managed Agents session's model requests if I override `model` and say nothing about location?**

The workspace's `default_inference_geo` applies, even if the agent had its own pin. In Claude Managed Agents (beta), the inference geo pin is the `inference_geo` setting within the `model` object, and it fixes the geography that serves model requests. A `model` override in `agent_with_overrides` replaces that object in full, so leaving `inference_geo` out removes the agent's pin for the session.

Including `inference_geo` in the override pins the session to the geography you give, which is also how you preserve the agent's existing pin while changing models. The platform checks the overridden value against the workspace's `allowed_inference_geos` at session creation. Java and PHP call the field `inferenceGeo`, and C# and Go call it `InferenceGeo`.